Long context prices on Claude Haiku 5.5 apply to prompts over 100,000 tokens, and avoiding them accounts for most of what a lower compaction trigger saves. Compaction summarizes a Messages API conversation at that trigger. In Anthropic's October 21, 2026 test, measured from the request after the first compaction through the last compaction, a request cost $0.00605 USD at the 150,000-token default and $0.00181 USD at 90,000. Priced entirely at the rates for prompts up to 100,000 tokens, the default would cost $0.00206 USD, leaving a 12% saving.